**What comes in and what goes out of a deployed legal summarizer**

At the input end of a production system built on the Claude API, files may show up as Word documents, text files or PDFs, and each expected format must be convertible. At the output end, a mistaken summary could expose the organization, or its clients, to legal liability, so a notice should state that the text is AI-generated and should be reviewed by legal professionals. These two deployment considerations are handling diverse document types and ensuring no liability.